Marguerite leads a platform team and is reviewing a proposal for an agent that tidies configuration files. Her question for the developer is who has the last word when the model wants to change something, and whether a person can be kept more or less involved depending on the job.

The Claude Agent SDK splits those roles. Claude determines which tools to call based on the task, and the developer controls whether the calls are allowed to execute. The amount of human oversight is set with `permission_mode` in Python or `permissionMode` in TypeScript. In `"default"` mode, for example, calls that need approval and aren't covered by allow rules trigger the `canUseTool` callback, and having no callback means deny. The mode does not act alone: the SDK evaluates the active mode together with the allow and deny rules in a fixed order.